**I wired up a webhook handler, triggered my deployment by hand to try it, and got no run event. Is my endpoint broken?**

Not necessarily. Claude Managed Agents scheduled deployments (beta, header `managed-agents-2026-04-01`) don't emit `deployment_run.*` webhook events for manual runs, so silence after a hand-triggered run is expected. Those events are delivered only for runs fired by the cron schedule, and they report the outcome: started, succeeded or failed.

A second family, `deployment.*`, covers lifecycle changes to the deployment itself: created, updated, paused, unpaused, archived and deleted. Together they let you react without polling. To check on a manual run, read its deployment run record instead, for example with `client.beta.deployment_runs.list(deployment_id=deployment.id)` in the Python SDK.